**MCP Python SDK: points to remember when defining tools**

The MCP Python SDK converts a function signature into a tool's JSON schema, so four practices apply when writing a tool:

- Import `Field` from pydantic and use it to add parameter descriptions.
- Specify each parameter's type with a type hint.
- Include error handling for edge cases, such as an invalid document ID.
- Give the tool a clear, descriptive name and description.

```python
from pydantic import Field
```